The AWS-side prerequisites for Claude customer-managed encryption keys (CMEK) with AWS KMS cover permissions and network access. Whoever prepares the key needs `kms:CreateKey`, for creating AWS KMS keys, and `kms:PutKeyPolicy`, for setting their key policies. Separately, any IP restriction placed on AWS KMS access has to let Anthropic's outbound IP addresses through. Both requirements apply whether the key will serve Claude Platform or Claude Enterprise.